Forcibly removing a self-hosted Claude Code runner from its pool sends the runner's assigned sessions back to the pool queue, except that a session already requeued repeatedly is marked stuck rather than queued once more. The Compliance API activity feed records the removal, identifying the runner in `runner_id` (for example "ccrunner_01HX...") and, optionally, the pool it left in `runner_pool_id` (for example "ccpool_01HX..."). The activity type for this event is `claude_code_runner_deleted`.